Priya is a solo developer who wants to see whether an AI model can build and edit spreadsheets inside a program that runs in its own window on her laptop instead of in a browser tab. She would like something she can open and poke at before designing her own tool.

Anthropic's Excel Demo fits that purpose. It lives in the `excel-demo` folder of Anthropic's Claude Agent SDK demos repository. It is a desktop application built with Electron and powered by Claude and the Claude Agent SDK, and it showcases creating, analyzing and manipulating spreadsheets with AI.

Priya should treat it as a learning aid on her own machine. The Excel Demo is intended for local development only. It should not be deployed to production or used at scale, so handing it to customers as a finished product is outside its purpose.